A laundromat chain's text-message responder, which told customers about machine outages and opening hours, has been silent for ages. The new developer opens the settings file and finds the model listed as `claude-instant-1.2`, with `claude-instant-1.1` and `claude-instant-1.0` commented out above it as spares.

None of the three can bring the responder back. These Claude Instant models were all retired on November 6, 2024. Retired means no longer available: requests fail, and on the Claude API the Messages API returns a 404 `not_found_error`. Anthropic recommends `claude-haiku-4-5-20251001` in place of each one, so the developer sets that ID, deletes the spare lines and tests the responder on typical customer texts. The date applies to Anthropic-operated platforms such as the Claude API. Partner-operated platforms, namely Amazon Bedrock and Claude Models on Google Cloud (Google managed), set their own retirement schedules.